When logging failed calls to the Claude Messages API, a reply that ended at its token limit or paused during a server-tool loop does not belong in the error count. Such a request succeeded: the response holds a message, and generation stopped normally for a reason stated in the body. Failures look different, since they carry a 4xx or 5xx status. The body field that gives the reason on a successful call is `stop_reason`.